Faster-growing companies usually carry higher multiples, and bigger companies often post better margins because they benefit from scale. Those two expectations serve as sanity checks on a comparable company analysis. They are called the growth-multiple correlation and the size-efficiency trade-off in comps-analysis, a skill that teaches Claude to build peer comparison spreadsheets and that Anthropic publishes in the market-researcher plugin of its financial-services repository.